`https://api.zoom.us/v2/webhooks` is the endpoint that the partner-built Zoom plugin's meeting-details-with-events guide (anthropics/knowledge-work-plugins) uses to list an app's webhook subscriptions. According to the guide, event subscriptions are configured at app creation time in the Marketplace portal, and this API request serves to verify subscription status. The request carries the access token in an `Authorization: Bearer` header.

```javascript
const response = await fetch(
  'https://api.zoom.us/v2/webhooks',
  {
    headers: { 'Authorization': `Bearer ${accessToken}` }
  }
);

const webhooks = await response.json();
console.log('Active webhooks:', webhooks);
```